After trying and removing several Claude Code plugins, a game developer suspects some extras are still installed: plugins that were pulled in automatically as dependencies and that nothing uses anymore.

Those leftovers are orphaned auto-installed plugin dependencies, and Claude Code 2.1.121 added a command that removes them:

```bash
claude plugin prune
```

The release also brought a `--prune` option for uninstalling. `plugin uninstall --prune` cascades, so the removal extends past the plugin being uninstalled to its dependencies. The developer can run `claude plugin prune` to clear the orphans that have built up already, and add `--prune` on future uninstalls. Both require version 2.1.121 or later.